**`<sample_input>` and `<ideal_output>` tags in Claude prompts**

`<sample_input>` and `<ideal_output>` are XML tags that can structure an example in a prompt for Claude. The first wraps the example input and the second wraps the example response, which makes clear to Claude what each part represents. Best practice is to always use XML tags to structure examples.

```xml
<sample_input>
Great game tonight!
</sample_input>
<ideal_output>
Positive
</ideal_output>
```